A Zoom integration may find a summary or transcript missing right after a meeting ends, because processing is not instant. It may also need an admin role for some endpoints and Zoom's approval before using RTMS for real-time transcript access, and most AI Companion panel features cannot be reached by API at all. These constraints appear in the limitations table of the AI Companion Integration guide, part of the partner-built Zoom plugin in anthropics/knowledge-work-plugins.